# Design note: one table for two activities that reference a BAA

A tool that stores entries from the Compliance API feed (`GET /v1/compliance/activities`) meets the Business Associate Agreement (BAA) in two activity types. Their field names overlap, but the events and the guarantees differ.

`org_hipaa_self_serve_enabled` is written when a primary owner accepts the BAA and enables the HIPAA configuration for the organization through the self-serve flow. Acceptance is part of the event, and the activity describes it with three strings. `baa_content_hash` is the SHA-256 digest of the accepted agreement, in hex. `baa_version_label` is the agreement's version label, such as "2026-05-06". `setup_guide_content_hash` is the hex SHA-256 digest of the HIPAA setup guide that was current when the configuration was enabled.

`org_hipaa_full_configuration_enabled` is written when the unified HIPAA configuration, which extends the HIPAA configuration to unified Claude, Claude Code cloud sessions and other cloud features, is enabled for the organization. It uses `baa_content_hash` and `baa_version_label` for the agreement that the administrator accepted at that step, in the same formats. On this type both fields are optional. They are absent when no agreement was accepted at that step, for example because Anthropic enabled the configuration.

| Field | Self-serve activity | Unified activity |
|---|---|---|
| `baa_content_hash` | string | optional string or null |
| `baa_version_label` | string | optional string or null |
| `setup_guide_content_hash` | string | not a field of this type |

A shared table therefore needs all three columns to be nullable, along with a column for `type`. An empty BAA column on a unified row says only that no agreement was accepted during that enablement step.